Moving a request from the basic `web_fetch_20250910` to `web_fetch_20260209` or a later version of Claude's web fetch tool brings in dynamic filtering, meaning code that Claude runs to discard irrelevant fetched content before it reaches the context window. That addition has a data handling consequence. Although web fetch is eligible for zero data retention (ZDR), subject to restrictions on Covered Models, these versions fall outside two specific arrangements by default; `"allowed_callers": ["direct"]` on the tool disables the filtering responsible. The two arrangements are named Legacy ZDR and EFS ZDR.